Claude Academy's course on teaching AI Fluency refers to Claude in many of its examples, but it does so for convenience. Nothing in the course requires a specific language model or any particular company's product. Educators can work through it with whichever AI assistant they prefer, or with a combination of several different models or products.